Jonas, a data engineer, gets a comment from Claude saying that his new batch job can drop rows. The code looks right to him, and he wants to see the evidence before rewriting anything.

Findings from Code Review, the managed service in which Claude reviews GitHub pull requests, can carry their own explanation. When the review recorded its reasoning, the finding has a collapsed section titled **Why this was flagged**. Expanding it shows two things: why Claude flagged the issue, and how Claude verified the problem. Jonas opens that section on the finding and compares Claude's verification with what he knows about the job. The section depends on the review having recorded its reasoning, so he shouldn't expect every finding to include one.